Amara writes the onboarding guide for new testers at a logistics firm. She remembers a command option from a forum post and wants to confirm that it really works that way before putting it in print. An answer based on a guess would mislead every new hire.

The `cypress-docs` skill in the Cypress plugin for Claude is built for such checks. It searches and extracts Cypress information from the official documentation at docs.cypress.io and cypress.io. The skill gives Claude two instructions. One is to prefer the LLM markdown versions of the documentation, found under `/llm/*`. The other is to refuse unverified claims about the Cypress API or about Cypress behavior. If the option Amara remembers cannot be verified, the skill's instruction is for Claude to decline to assert it.